The daily-production-report skill in Anthropic's Claude for Manufacturing plugin proposes schedule moves per significant exception, not for the day as a whole. Sometimes several exceptions each need a move and those moves interact, for example when all of them want the same cell. In that case the skill tells Claude to say that they interact, to present the moves separately with the conflict named, and to stop there rather than compose them into a schedule.